**Can I just watch `updated_at` to detect when Anthropic changes a customer's status on their Claude API user profile?**

That approach can miss changes. On a `BetaUserProfile`, the beta record of an entity your platform serves, `updated_at` is the time the profile was last modified, in RFC 3339 format:

```json
"updated_at": "2026-03-15T10:00:00Z"
```

It normally also updates shortly after Anthropic gives the profile an approval or withdraws one. Other changes to the statuses that Anthropic reports do not always update it, so an unchanged timestamp is no proof that the statuses stayed the same. Read the status itself, whichever one your code depends on, rather than using the timestamp as a change signal.